Omar, a grant writer at a nonprofit, asked Claude to move updated program costs from his Excel workbook into a Word proposal. He waited until Claude finished, looked at the proposal, and the table still showed the old amounts. His instinct was to copy the cells over manually.

Omar is using the Claude for M365 add-ins to work across Microsoft 365 apps, where Claude reads from one open file and writes to another. Claude handles open files in sequence, so waiting and then checking the target file comes first. When the changes still don't appear after that, he may need to ask Claude to refresh or re-read the file.

He types, "Please re-read the proposal and check the cost table." Both files stay open, since Claude reaches only files currently open in Excel, PowerPoint, or Word, with "Let Claude work across files" turned on.